`Interrupt` is a Claude Code hook event available from Claude Code v2.1.335 onward. It runs when an interrupt cuts off Claude's turn in the main conversation, and pressing `Esc` is one way that happens. Handlers attached to it are meant for logging the interrupted turn or cleaning up afterward. Claude Code pays no attention to the handler's exit code or output, with `terminalSequence` as the single exception.